**Advisor tool: where it is a weaker fit**

The advisor tool, a beta Claude API feature that lets a lower-cost executor model consult a higher-intelligence advisor model, is a weaker fit in three situations. The first is single-turn Q&A, which has nothing to plan. The second is a pure pass-through model picker, where users already choose their own tradeoff between cost and quality. The third is a workload in which every turn genuinely requires the advisor model's full capability.